Sofia maintains four sites on Netlify, each built with a different front-end tool. She wants the code that Claude Code helps her write to follow the platform's present-day habits, including how a function reads a setting such as an API key.

The Netlify Skills plugin for Claude Code is built with that emphasis. Its marketplace listing names three current Netlify conventions that it stresses. The first is v2 functions. The second is reading environment variables with this call:

```
Netlify.env.get()
```

The third is framework-aware adapters for Vite, Astro, Next.js and TanStack. If Sofia's sites use those four, each has an adapter the plugin covers. She installs Netlify Skills, works in whichever Netlify project she needs, and asks Claude about functions, environment variables or the adapter for that framework.